**Where are the items in a `List()` response, and how do I reach page two?**

*Anthropic Go SDK, message batches. I want manual control.*

A `.List()` method fetches a single page. The items sit in `page.Data`, and the response's `GetNextPage()` helper fetches the following page. Reassign both `page` and `err` each time, and continue while `page` isn't `nil`:

```go
page, err := client.Messages.Batches.List(context.TODO(), anthropic.MessageBatchListParams{
	Limit: anthropic.Int(20),
})
for page != nil {
	fmt.Println("batches on this page:", len(page.Data))
	page, err = page.GetNextPage()
}
if err != nil {
	panic(err.Error())
}
```

Check `err` once the loop has ended, as shown. If page boundaries don't matter to you, the `.ListAutoPaging()` methods iterate over items across all pages and do the fetching themselves.